**I've got a meeting tomorrow with someone I haven't spoken to in ages. If I hook my solstone journal up to Claude, can it help me prepare, or is it only good for plain searching?**

Meeting preparation is one of the uses named for the solstone connector, which lets Claude work from the journal a person keeps in solstone, a personal journal platform. You can ask Claude to look that person up before you meet. The connector's listing gives two other examples: catching up on a project and finding what was said in a conversation. In all three cases, Claude draws on what is in your solstone journal.